Setup for a Claude Enterprise MCP tunnel keeps a certificate authority (CA) that it finds in the namespace, so leftovers from a removed install matter. List them with `kubectl -n mcp-tunnel get secrets`. An earlier Secret of that install means choosing another install name and repeating the step that stores the connect token. If that step already created `tunnel-connect` in the old namespace, delete it. Only when no earlier Secret appears can you ignore the namespace's `AlreadyExists` error.